# Side by side: fixed spec or proposed options for Claude Sonnet 5 design work

Loose corrections such as "make it clean and minimal" tend to push Claude Sonnet 5 from one fixed palette to another. Only the palette changes, and real variety does not appear. Two prompting methods reliably move the model off its default look.

| | Concrete spec | Options first |
|---|---|---|
| Who sets the look | The author of the brief | The user, choosing among proposals |
| What the prompt holds | Exact values | A request for several directions before any building |
| Why it works | Claude Sonnet 5 follows explicit specs precisely | It breaks the default and gives the user control |

**What a concrete spec pins down.** A landing-page brief for a supplement brand can fix a 4px corner radius across cards, buttons, inputs, and media frames, hover behavior of `transition: all 160ms ease out`, Alumni Sans SC for the small sub text, and a palette of five hex colors. It can also set the order of the page: hero, benefit grid, ingredients section, CTA.

**What an options-first prompt asks for.** It requests 4 distinct visual directions tailored to the brief. Each one lists a background hex, an accent hex, and a typeface, followed by a one-line rationale. The model asks the user to pick one and implements only that direction.

**When runs must differ.** Claude Sonnet 5 does not accept `temperature`, so sampling settings cannot supply variety. Options first is the recommended way to get meaningfully different design directions across runs. For tone and variety in prose, use system-prompt instructions.

**Going further.** The frontend-design skill (`plugins/frontend-design/skills/frontend-design/SKILL.md` in anthropics/claude-code on GitHub) covers avoiding generic AI design in more depth than a short `<frontend_aesthetics>` prompt directive does. That directive still pairs well with either method.